**Why some purchases may not appear when asking Claude about a linked account**

A shopper asking Claude about past purchases may find that some are absent, for either of two reasons. Anything marked sensitive is always left out. And where a brand linked the retail account under the shopper's email, the visible purchases are restricted to the ones that brand received. These two rules govern the purchase data available through the Subtotal: For Shoppers plugin in the Claude marketplace.